Some API responses have no errors to report, so a schema may need a field that is optional and can be null. When the schema for Claude structured outputs (schema-following JSON responses) is written as a Pydantic model for the Anthropic Python SDK, that field is a union with `None` plus a `None` default, written as `errors: list[APIError] | None = None`.

```python
from pydantic import BaseModel

client = Anthropic()


class APIError(BaseModel):
    code: str
    detail: str


class APIResponse(BaseModel):
    status: str
    errors: list[APIError] | None = None


response = client.messages.parse(
    model="claude-opus-5-6",
    max_tokens=1024,
    output_format=APIResponse,
    messages=[{"role": "user", "content": "Write a successful API response."}],
)
```